**Declaring the computer toolset**

The computer toolset is the generally available (GA) way to enable computer use, Claude's desktop control tool, on the Claude API models and platforms that offer it. Requests need no beta header. The declaration is a single entry in `tools`, and that entry takes neither a `name` nor display dimensions:

```json
{"type": "computer_toolset_20260801"}
```